**Beyond email: the wider scope of the Email Marketing for GoHighLevel plugin**

Email Marketing for GoHighLevel is a MakeBox plugin in the Claude marketplace, and although it is named for email, its listing describes a much broader toolset. According to the listing, a user of the plugin gets all MakeBox tools for GoHighLevel. The stated total is more than 700 actions. The areas named are contacts, conversations, calendars, deals, workflows, invoices, social posts and AI agents, and the list ends with "and more."

The listing makes a related claim about plans: one MakeBox plan covers all the tools, and the same plan covers all MakeBox plugins for GoHighLevel.

Two included components are relevant to this wider scope. The first is the plugin's connector, Makebox Ghl, whose entry says that it connects to `mcp.makebox.ai`. The second is a skill, one of the plugin's named tasks, called `more-gohighlevel-tools`. This skill reads or changes parts of GoHighLevel other than email campaigns, and it can also lay out everything that MakeBox is able to do in GoHighLevel. Its description sets a condition on its use: it is for cases in which no other installed skill fits the request.